Two different problems can make a Glean Client API call fail: trouble with the credential or trouble with the query. When the credential has not been configured, or does not have access, the enterprise-search skill from Anthropic's claude-tag-plugins repository says to expect `401` or `403`. When the query itself is invalid, meaning its operators cannot be parsed or it uses an enum value that is unknown, the status is `422`.